**Right-clicking a point or an element in the browser**

A right-click in the Claude Messages API's browser toolset can be aimed at a viewport coordinate or at a page element named by its reference. Both kinds of target are handled by the same tool. That tool is `right_click`, and the object describing its input is `BrowserRightClickInput`, documented with this description:

```
BrowserRightClickInput object
  Right-click at a viewport coordinate or on an element by reference.
```